# How to find the right Claude Help Center articles for a first SSO and provisioning rollout

This reading plan is for an administrator who is about to turn on single sign-on (SSO) and provisioning for a Claude team. All three articles below are in the Claude Help Center collection "Identity management (SSO, JIT, SCIM)".

**1. Review the considerations before you enable anything.** Open "Important considerations before enabling single sign-on (SSO) and JIT/SCIM provisioning". The title places it ahead of the setup work, and it applies to both halves of the rollout: SSO on one side, and provisioning with JIT or SCIM on the other. Reading it only after the features are switched on misses the moment it was written for.

**2. Use the SSO article for single sign-on.** The instructions for giving a team single sign-on are in "Set up single sign-on (SSO)".

**3. Use the provisioning article for JIT or SCIM.** JIT and SCIM are the two ways the Help Center names for provisioning a team. Whichever one you plan to use, the article to follow is "Set up JIT or SCIM provisioning".

To check your plan, match each task to a title. Preparation goes with the "Important considerations" article, single sign-on goes with the SSO setup article, and provisioning goes with the JIT or SCIM setup article. A rollout that includes both SSO and provisioning draws on all three.